**Getting the whole team onto one Claude artifact**

*Question:* I'm pretty new to Claude. I had it make a launch planner as an artifact and I love it, but now my teammates want in. How do we all end up looking at the same planner instead of separate versions?

*Answer:* Use the artifact's Share button. You have two routes there: add your teammates by email, or share the artifact with everyone in your organization and send them the link. Sharing is what lets the team view and edit the same artifact. People you add can comment at first, so give them more access in Share if they should change entries. On Team and Enterprise plans, organization-wide sharing lets anyone in the organization open it, including people who never got the link.